AI Fluency for Scientists (beta), offered on Claude Academy, has learners build three things. The first is a workspace where Claude already knows the learner's research, so it no longer needs explaining. The second is an agent that finds new papers in the learner's field and reports every week. The third is a five-task benchmark that shows whether a new model is better at the learner's own work.